**Q: As long as the advising model isn't weaker than the main one, I'm fine, correct? This is for the advisor tool.**

That is one of two general conditions. In the advisor tool (beta, type `advisor_20260301`), the advisor should be at least as capable as the executor, which is the top-level model doing the task, and also at least as capable as Claude Sonnet 4.6. The Sonnet 4.6 floor holds whichever executor you choose.

Treat both conditions as a general guide. The exact answer is the set of supported advisors listed for your executor model, and it can't be guessed from family names. Claude Haiku 5.5, for instance, may advise Claude Sonnet 5, while Claude Opus 4.8 may not advise Claude Sonnet 5.5. An unlisted pair returns a `400 invalid_request_error`.